Amara is a student learning the Model Context Protocol (MCP). She has not written a server yet and wants something real to connect to and poke at.

The MCP Inspector web client supplies that on a first launch, when it seeds its catalog (the file behind the server list, by default `~/.mcp-inspector/mcp.json`) with three samples:

- a filesystem server scoped to `/tmp`
- the canonical "everything" reference server
- the MCP org's hosted example server, which uses Streamable HTTP, with OAuth via dynamic client registration

She runs `mcp-inspector --web`, opens the URL that the launcher prints, and picks a sample on the Servers screen. The samples are particular to the web client: the Inspector's CLI and TUI seed an empty catalog instead. A file passed with `--config <path>` is never seeded at all.